# Decision guide: when to give Claude the web search tool, and when to narrow it

**Does the task suit web search?** Claude's built-in web search tool, used through the Claude API, works best for four kinds of work:

- current events and recent developments
- specialized information that is not in Claude's training data
- fact-checking and finding authoritative sources
- research tasks that require up-to-date information

A product that answers questions about this week's news fits the first category, and one that verifies claims in a draft fits the third.

**Do you need to build the search yourself?** No. Other tools require the developer to provide an implementation, but Claude runs the whole search process for this one automatically. You provide a simple schema, and your organization must have enabled the Web Search tool in the settings console beforehand.

**Should searches be limited to certain sites?** Add the `allowed_domains` field when you want reliable, authoritative sources. It restricts searches to the domains that you list, as in this Python schema:

```python
web_search_schema = {
    "type": "web_search_20250305",
    "name": "web_search",
    "max_uses": 5,
    "allowed_domains": ["nih.gov"]
}
```

Medical and exercise advice are good cases for the restriction. The domain nih.gov covers PubMed, a collection of citations for biomedical literature, so limiting searches to it gives evidence-based information rather than random blog content.